**Q: My Claude Code mod updates a value very rapidly. Should I debounce `$.ui.invalidate` myself? Also, some numbers never show up on screen.**

No debounce is necessary. Claude Code throttles how often each render site (such as your pane) redraws, so calling `$.ui.invalidate` on every data change is fine.

That throttle also explains the missing numbers. Calls arriving faster than the site's limit get merged into a single redraw, which runs your `ui.render` hook once and reads the data as it stands at that instant. The newest value appears and the ones in between are skipped. For the same reason, an animation is capped at the site's redraw limit, however often you invalidate.